**Does `anthropic_beta_tunnel_certificate` tell me when a cert expires or whether it's still trusted?**

It does. The resource in the Anthropic Terraform provider exposes three read-only attributes, each an RFC 3339 datetime string. `created_at` records when the certificate was registered. `expires_at` records when it expires, and is `null` if the certificate does not expire. `archived_at` records when it was archived, and is null while the certificate is still in the tunnel's trusted set. Read `expires_at` for the expiry date and `archived_at` to see whether the certificate has been archived.